**Architecture decision record: fixed settings for a threaded support agent (Claude API)**

**Context.** Our support agent resolves tickets over many model calls. Every call pays its own time to first token (TTFT), which often makes call count the dominant latency term for a multi-turn agent. We also want to try a message thread, which lets calls after the first send only new messages and holds part of the request fixed.

**Conflicts found.** Four current behaviors change a setting partway through a conversation: a router that switches models, a top-level change of effort on hard tickets, a rewrite of `system` after triage, and an edit to `tools` at escalation. Each clashes with a thread. A top-level change of thinking would clash in the same way.

**Decisions.**

1. Agent-loop efficiency comes first. We aim for fewer calls and for calls that overlap, for example by returning more per tool call and executing independent parallel tool calls concurrently.
2. In the threaded version, the model, top-level effort, top-level thinking, `system` and `tools` are chosen at the start and left alone.
3. Long tickets may need context editing (clearing older content on the server) or compaction (summarizing it). Where the thread excludes the lever that we need, we do not stack them. The thread and that lever are measured as alternatives.
4. Anything that takes the excluded lever's place changes what the model reads, so recall is checked on the eval again before rollout.

**Consequences.** The threaded version gives up mid-conversation routing. The unthreaded version keeps it and uploads the whole conversation on every call. Measurement decides which one ships.